Strict mode builds a grammar from a Claude API request's tools, and on Claude 5.5 and earlier models that construction is independent of `defer_loading`, the setting that holds a tool back until tool search discovers it. The full tool list feeds the grammar whether a given tool is deferred or not. As a result, grammar caching is preserved on those models when tools load dynamically.